A memory store mounted by a Claude Managed Agents (beta) session is part of what a workflow run's threads share. A workflow run executes an agent-written program whose agents each work in a session thread, and all of those threads work in the session's sandbox. As a result, every thread works with the same files, the memory store's files included. Conversation history is the part that isn't shared: each thread has its own.